The `name` of an MCP (Model Context Protocol) server declaration in Claude Managed Agents is a unique value that the server's toolset refers back to through `mcp_server_name`. It is one of three required fields in an `mcp_servers` entry. The others are `type`, set to `"url"`, and `url`, the server's endpoint on the Streamable HTTP transport. Below, `linear` ties the two entries together.

```json
{
  "mcp_servers": [
    { "type": "url", "name": "linear", "url": "https://mcp.linear.app/mcp" }
  ],
  "tools": [
    { "type": "mcp_toolset", "mcp_server_name": "linear" }
  ]
}
```